**Personal, project or group token for Claude Tag's GitLab connector?**

*We have several GitLab groups. Should I generate a group token for each, or just use my own account's token?*

The recommended choice is a personal access token belonging to a dedicated GitLab service account, meaning an account created for Claude to use. The Claude Tag GitLab connector holds a single token, and a service account's token gives you one identity that covers every group you add that account to. That suits your multi-group setup.

Project access tokens and group access tokens are accepted too. They make sense when Claude only needs to reach one project or one group, since that is as far as such a token goes.